**Timeline of one request in the assistant-ui spreadsheet analyst**

This sequence follows a user of the assistant-ui × Claude Managed Agents quickstart who attaches a CSV and asks, "Summarize this file, then chart revenue by month."

**Before the message leaves.** Dropping the CSV on the composer runs the attachment adapter in `attachments.ts`. It awaits `initialize()` so that a session exists, uploads the file to the Files API, and mounts it read-only in the sandbox with `sessions.resources.add`, under `/mnt/session/uploads/`.

**On send.** The message only tells the analyst where the file is. The thread shows the mounted file as a chip.

**While the analyst writes.** The live stream was opened with `event_deltas: ["agent.message", "agent.thinking"]`. Where the organization has token previews enabled, `event_start` arrives first, then `event_delta` fragments, then the buffered `agent.message`. The app's reducer, which converts events into chat messages, folds the fragments into the text and reconciles them with the buffered event; each preview is a verbatim prefix of that final message.

**At the chart.** The analyst calls `show_chart`, a custom tool that Managed Agents leaves to the client. The session parks, the card draws an inline SVG chart from the call's input, and the session controller returns a `user.custom_tool_result` reading "Rendered to the user in the chat." so the agent continues.

**After any deliverables.** Files written to `/mnt/session/outputs/` are meant to return as download chips through `files.list({ scope_id })`. The `scope_id` parameter is not yet enabled on every organization. Without it, the call fails with `400 unknown field scope_id`, `session-files.ts` catches the error, and only upload chips appear.